**Q: New to this. What kinds of jobs is Cowork's computer use good for?**

It suits work that involves the apps and files on your own machine. Computer use lets Claude click, type, and open apps in Claude Cowork on Claude Desktop (macOS or Windows; beta for Pro, Max, and Ultra plans). Three typical jobs:

- Building a competitive analysis from local files and connected tools, then compiling it into a formatted report.
- Opening your phone simulator, interacting with an app you developed, and finding UX issues.
- Navigating apps that have no connector, such as an internal dashboard or a specialized tool your team uses.

Since you're new, begin with simple tasks like research or organizing; complex multi-step workflows can be a struggle for it.